**We flipped the Tenant usage keys switch off for our Claude for Government tenant last week, so I assume the old keys are gone for good. Right?**

Not quite. Turning off the **Tenant usage keys** setting for the tenant makes requests from those keys get refused, but it does not revoke the keys. They still exist.

Tenant usage keys (beta) are the keys that read usage and estimated cost across a tenant's organizations through the Analytics API, and there are two actions that work on an individual key. Rotate a key when you want to replace it. Revoke a key when you want to stop it. If your goal was to retire those keys, revoke them rather than relying on the tenant switch.